The app runs fine in Diego's project folder, yet it fails with missing environment variables whenever Claude works on an isolated copy from the Claude Desktop Code tab. Diego, a freelance web developer, has been pasting his `.env` file into each new copy.

Those copies are Git worktrees, created when **Worktree** is turned on before a session starts in a Git repository. His `.env` is gitignored, meaning Git is told to ignore it. To include gitignored files like `.env` in new worktrees, he creates a `.worktreeinclude` file in the project root.

One caution applies at the other end of the session's life. Files that Git ignores don't count as changes, so Desktop can delete the worktree when the session is archived. If Diego needs ignored files from a worktree, he copies them to a folder outside it first.